`webinar:read` and its admin counterpart `webinar:read:admin`, two Zoom classic OAuth scopes, reach beyond a webinar's setup into attendance and past events. The classic scopes reference in the partner-built Zoom plugin, kept in Anthropic's knowledge-work-plugins repository, associates each of them with List past webinar instances, List past webinar poll results, List Q&As of a past webinar, List webinar participants and Get webinar absentees. These five belong to the 19 APIs listed for each scope.